**What `APIException` covers in the Claude API PHP SDK**

`APIException` is the broadest error class in `Anthropic\Core\Exceptions`, with one gap: it doesn't catch a connection that drops in mid-stream. It does cover the cases of two narrower classes. `APIConnectionException` stands for a client timeout or a connection failure before any response arrives. `APIStatusException` stands for every error response and for an error event in a stream, and its `status` identifies statuses that lack a class, such as 402.

```php
try {
    // Claude API call
} catch (APIStatusException $e) {
    echo $e->status;
} catch (APIConnectionException $e) {
    // no response, or client timeout
}
```